Google Play purchases of Claude Pro, Max or Ultra are handled through Google Play when the user upgrades to a Claude Team plan. Anthropic asks Google Play to cancel the individual subscription and refund the unused time, and these refunds usually take one to two weeks. The user should check Google Play after the upgrade and cancel the plan there if it is still active.